A chief digital officer at a home goods chain has budget approval to bring AI into the business and wonders whether the first job is choosing tools. Anthropic's Enterprise AI Transformation Guide for Retail puts something else first. Its Step 1, titled "Lay the foundation," says that driving enterprise-wide AI transformation "starts with proactive organizational groundwork." The guide divides that groundwork into two parts. One is stakeholder alignment, meaning agreement and support across merchandising, marketing, operations and technology teams. The other is governance: frameworks covering customer data privacy and brand standards. Following the guide, the officer would start by bringing those four groups of teams together and by drafting rules for how customer data and brand voice are handled.